**Learning when and how a connector user authenticated**

An authorization server for a Claude connector may want to know when a user authenticated and what the identity provider reported about it. A Claude-issued assertion in Enterprise Managed Auth, available on Team and Enterprise plans, can carry this but doesn't have to. The time is that of the identity provider's authentication, or otherwise of the sign-in to Claude, and it appears as `auth_time`. The provider's own values are relayed unchanged as `amr` and `acr`. Don't conclude that multi-factor authentication was skipped just because `amr` isn't there.